**What does Claude receive if an MCP tool returns only structured data and no text? I'm following the TypeScript client example.**

Claude gets the structured data as JSON in a text block. A Model Context Protocol (MCP) tool result can carry `structuredContent`, data that an application can use directly. The TypeScript "Build an MCP client" tutorial (TypeScript MCP SDK 2.0.0 or higher) adds it to the converted `content` array when the result has no non-empty text block:

```typescript
if (
  result.structuredContent !== undefined &&
  !result.content.some((block) => block.type === "text" && block.text !== "")
) {
  content.push({
    type: "text",
    text: JSON.stringify(result.structuredContent),
  });
}
```

Both conditions must hold. When the MCP result already includes a text block with something in it, Claude receives that text and the client does not append the JSON.